**Connect storage**, not **Finish setup**, is where you restart when Enterprise Frontier Safeguards (beta) needs a new Amazon S3 bucket name, because **Finish setup** keeps the AWS account and bucket name you entered. A new name, with its own key and roles, fixes "Another organization's External Storage" in three cases: **Test setup** still fails after a retest, no other organization has used the AWS account, or it's the only failed check under **Sealed Safety Data storage** at workspace save. Tell your Anthropic account team if the new bucket fails **Test setup** the same way.